**Session lifecycle webhooks in Claude Managed Agents**

Managed Agents can notify an HTTPS endpoint when a session changes state. Each notification is a webhook whose `data.type` field names the event, and whose payload holds only that type and resource IDs. A handful of types trace the life of a session.

Execution is reported by `session.status_run_started`. It fires on every transition to `running`, so a session that stops for input and then continues produces it more than once. When a transient error interrupts the work, `session.status_rescheduled` says that the session is retrying automatically.

A pause is reported by `session.status_idled`. The agent may be waiting for a tool approval, a custom tool result or the next message, or the session may have paused at its session budget, the cap that stops a session once it is reached. Sessions that use async tools need extra care, because this webhook might not fire for a call that waits on you.

Two further types describe changes along the way. `session.updated` covers changed properties such as the name or configuration. `session.outcome_evaluation_ended` marks the end of one iteration of the outcome grader.

The end of a session arrives as `session.status_terminated`. That type covers both completion and error, so receiving it does not show that something went wrong.

Deletion is separate from termination. After `session.deleted` the session is permanently gone and no object remains to retrieve. A handler that normally fetches the session by `data.session_id` skips the fetch for this type and accepts the event as final.